**Q: Claude was partway through a task and couldn't load a website it needed. We're on Claude Enterprise and haven't blocked anything. Why would that happen?**

Nobody had to block anything, because the relevant setting starts out off. When Claude can't reach a website during a task in Claude Enterprise, check **Allow network egress**. It's in Organization settings under Capabilities > Code execution, and it is off by default for Enterprise. Pass the problem to your helpdesk or admin and name that setting. Network egress is also one of the areas that admins review in the check-settings stage when they roll out unified Claude, the experience that brings chat and Cowork together.